Anthropic's Terminal-Bench 3 cost measurement took place on August 27 to 28, 2026. It covered the 74 tasks of Terminal-Bench version 3.0, a public terminal-agent benchmark, on Claude Managed Agents at `high` effort. Two custom tools, a shell and a file editor, replaced the platform's built-in tools. Single runs swing by 5 to 11 points. The scores cannot be compared with the public Terminal-Bench leaderboard, nor with the Terminal-Bench 4.0 results in the Claude Opus 5.5 system card.